**Memory got its own header. Did vaults get one too?**

*Since Memory Stores in Claude Managed Agents use a dedicated beta value, I went hunting for the equivalent for vaults, credentials and deployments and came up empty. Am I missing it?*

Nothing is missing, because those three have no separate header. Vaults, Credentials and Deployments are all enabled by `managed-agents-2026-04-01`, the same beta header that covers Agents and Sessions. The Anthropic SDK sets it automatically on `client.beta.vaults.*`, `client.beta.deployments.*` and `client.beta.deployment_runs.*` calls, so SDK code passes nothing extra. A raw HTTP client sends `anthropic-beta: managed-agents-2026-04-01`. Memory Stores is the feature that differs: its endpoints take `agent-memory-2026-07-22` in place of the general header and return a 400 when both are sent.